**What permission does programmatic access need for a Claude Platform MCP tunnel, and what does it get me over doing things by hand?**

It needs a Workload Identity Federation rule with the `workspace:manage_tunnels` scope. That scope is a requirement of this mode.

With the rule in place, the setup component (the `setup` binary that runs alongside your tunnel containers) handles provisioning. It authenticates to the Tunnels API through Workload Identity Federation and fetches the tunnel token. It then generates a CA and a server certificate locally and registers the CA with Anthropic.

The benefit is that no long-lived secret gets copied by hand. Access to MCP tunnels on Claude Platform must be requested, as they are in research preview.